A "walk" in the Claude Compliance API is one pass through a session's transcript pages. When a newest-first walk of a very large local session (run on a user's machine) fails with `transcript_page_read_limit_exceeded`, begin a new one oldest first, with no `page` parameter:

```text
GET /v1/compliance/apps/sessions/local/{session_id}/messages?order=asc
```

Leaving out `order` entirely works too. Pass each `next_page` value back as `page` until `next_page` is `null`, and give the client a request timeout of at least 5 minutes. Messages stored during the first attempt keep the same `id`, so deduplicate on that field.